Since agents in Claude Managed Agents (beta) persist after they are made, a Rust program that uses one needs only its ID and should not create it again. That leaves the question of where the definition lives. Anthropic recommends keeping it, along with the definition of the environment the agent runs in, as files under version control. The command that syncs those files is `ant apply`.